**Setting the background model in Claude Code**

Claude Code's background functionality and its `haiku` alias both take their model from one environment variable. Some configurations still contain `ANTHROPIC_SMALL_FAST_MODEL`, but that name is deprecated. The variable to use in its place is `ANTHROPIC_DEFAULT_HAIKU_MODEL`, whose value has to be a full model name or the matching identifier from your API provider.